# Which setting wins? Questions about overlapping MCP Inspector variables

Several MCP Inspector settings can be given in more than one way. Each overlap has its own rule.

**My shell exports both `MCP_PROXY_AUTH_TOKEN` and `MCP_INSPECTOR_API_TOKEN`. Which is the web backend's session token?**
`MCP_INSPECTOR_API_TOKEN` is used. The other is the deprecated v1 name and counts only when the new one is unset. With no pinned token, the backend generates a random one per launch.

**Does `SERVER_PORT` still do anything?**
In v1 it was the proxy port. Now it is a fallback for the MCP Apps sandbox port, consulted when `MCP_SANDBOX_PORT` (default `6275`) is unset or invalid. The app-origin server for apps declaring `_meta.ui.domain` has a separate variable, `MCP_APP_ORIGIN_PORT` (default `6278`). Setting either of those two port variables to `0` lets the OS choose.

**What sets the public address of the Events webhook receiver?**
The `--webhook-public-address` flag beats `MCP_WEBHOOK_PUBLIC_ADDRESS`, and **Client Settings → Webhook receiver** can alter the address until the process exits. The variable is ignored, with a warning, when it is not an absolute `http(s)` URL or when it includes credentials, a query string or a fragment.

**Where is the file secret store, which holds credentials, written?**
It goes to `MCP_INSPECTOR_SECRET_FILE` when that is set. The next choice is `secrets.json` in `MCP_STORAGE_DIR`, and the last is `~/.mcp-inspector/secrets.json`.

**Which passphrase variable encrypts that store if both are present?**
Neither wins. Combining `MCP_INSPECTOR_SECRET_KEY_FILE` with a non-blank `MCP_INSPECTOR_SECRET_KEY` is an error. The latter holds the passphrase itself, which should be a generated, high-entropy value.